**Q: I assumed a Claude Code "cloud session" just meant using it in the browser. Does anything else count?**

The browser is only one entry point. A Claude Code cloud session is any session that runs somewhere other than the developer's machine, whichever surface started it. Developers start cloud sessions from claude.ai, the mobile app, the desktop app, cloud scheduled tasks, and the terminal:

```bash
claude --cloud
```

A session started that way from your own terminal still counts as a cloud session, because it executes elsewhere. By default that place is Anthropic's infrastructure. Team and Enterprise organizations can instead route cloud sessions to a self-hosted environment inside their own network, a public beta feature that is off by default.